City council meetings run anywhere from twenty minutes to six hours, and a local civic app sends each transcript to Claude blind, learning only afterward that one was too long or that a burst used too much capacity.

A check beforehand addresses both problems. The Claude token counting endpoint, `messages/count_tokens`, accepts the same structured inputs as a message request and returns `input_tokens`. The app can compare that number with the model's context window and split or trim a transcript that would not fit. It can also add up counts for queued transcripts and pace them to stay within its usage tier.

Counting is free, has its own requests-per-minute limit and leaves the message creation limit untouched. The app should pass the `model` it will really use and leave some margin, because the count is an estimate that may differ by a small amount.